**I was heads-down for a few days and our launch channel exploded with decisions, status updates and copy changes. What's a good way to ask Claude Tag what I missed?**

Ask for a recap in that Slack channel and bound it with a time window:

```text
@Claude catch me up on this channel since Monday: what got decided, what's still open, and anything waiting on marketing.
```

The phrase "since Monday" is the time window. It bounds the recap, so the result comes back in a shape you can check. The rest of the prompt names the three things you want covered: decisions, open items and anything waiting on marketing. Recaps need no connection, because they work on Slack content alone, and the recap lands in the thread of your message.